Claude's pricing plans, as listed on Anthropic's claude.com homepage, number six: Free, Pro, Max, Ultra, Team, and Enterprise. Two conditions accompany the prices shown there. They don't include applicable tax, and both prices and plans are subject to change at Anthropic's discretion. Of the six, Free is the one that requires no payment.